**When agent pods can still reach the internet**

Agent pods have open internet access if the cluster's network plugin (CNI) disregards `NetworkPolicy`, even with the policy manifest applied. Avoiding that outcome means running a plugin that enforces such policies: Cilium, Calico, GKE Dataplane V2, or the VPC CNI policy add-on on EKS. The Claude Agent SDK Kubernetes hosting cookbook lists this as one of three things that vary by environment, and its egress lockdown depends on it.